The engineer installing a Claude Enterprise MCP tunnel for a hotel chain's booking system has cluster access but no valid credential for the setup component. She searches the cluster for a way to generate one herself.

What she needs is a setup token, and it comes from claude.ai. An Owner (Owner or Primary Owner) opens the tunnel's page from **Organization settings > Tunnels** and creates one under **Setup tokens**. It has to be created for this particular tunnel.

Suppose she runs setup with the fresh token and sees the same failure as before. At that point the next step is to contact the Anthropic account team.

These instructions cover research preview tunnels only from release 3.0.0 onward.